To keep Claude from acting on files and email with certain Microsoft Purview sensitivity labels, a Claude Enterprise Owner opens Organization settings, connects the organization's Microsoft Entra tenant, and selects the labels. The restriction then applies in the Microsoft 365 connector and in Claude for Excel, PowerPoint, Word, and Outlook. This feature is called label blocking. Coverage is not complete, since some files and surfaces fall outside it and it relies on the labels that Microsoft reports.